**Q: Someone pasted our token into a comment in the same config file. Will Claude Code's `extract` mask catch that copy too?**

Turn on `maskDuplicates` for that. This Boolean on a `mask` entry in `sandbox.credentials.files` is `false` by default. Set to `true`, it makes Claude Code also replace exact copies of each masked value that appear elsewhere in the file, and a secret left in a comment is the typical case.

Two limits apply. The match is on raw substrings, so keep the option for long, high-entropy secrets. And Claude Code consults the field only when the entry also sets `extract` or `decode`; without either, the entire file is replaced by one sentinel anyway.